Brand clearance, watch support and trademark research are the three workflows for which one Claude marketplace listing calls its server a strong fit. The reasons it gives are that users can quickly gauge the volume of results, pull up the details of a record, get at goods text, and open records in full text. These claims come from the listing for the Clarivate IPOne CompuMark Trademark MCP server.